The digest skill, in the Enterprise Search plugin of Anthropic's GitHub repository anthropics/knowledge-work-plugins, instructs Claude to deduplicate activity across sources. Because a digest scans several connected tools at once, including chat, email, cloud storage and project trackers, one event can turn up more than once. The skill's example is a decision that appears in both chat and email: Claude is to report it as one entry in the digest.